Where an MCP server runs affects how a Go developer connects it to Claude. One route is to open a session from your own program and let the Go SDK's `mcp` package turn the server's tools into tools for the beta tool runner. If the server is remote and the Claude API is able to reach it, there is another feature to look at: the MCP Connector.